Requests made with an organization-wide Anthropic API key must carry an extra header, and the Claude Academy course "Building with the Claude API" doesn't send it. Learners avoid the mismatch by choosing Default workspace in the Scope field when they create their key in the Claude Console, provided their organization and role show that field.